**How does Anthropic's clinical-trial-protocol skill work out sample size when my primary endpoint is something like mean change in blood pressure?**

That is a continuous endpoint, meaning a mean or score change. Step 4 (Protocol Operations and Statistics) of the clinical-trial-protocol skill, in Anthropic's anthropics/healthcare GitHub repository, handles it by running a Python calculator with your expected effect size (the mean difference between groups) and standard deviation:

```bash
python scripts/sample_size_calculator.py \
  --type continuous \
  --effect-size [user provided value] \
  --std-dev [user provided value] \
  --alpha [user provided or 0.05] \
  --power [user provided or 0.80] \
  --dropout [user provided or 0.15] \
  --design [superiority or noninferiority] \
  --output waypoints/02_sample_size_calculation.json
```

The `--design` flag takes either superiority or noninferiority, and the results are written to `waypoints/02_sample_size_calculation.json`.